Two autonomous worker agents pointed at one codebase, database or file system can end up editing the same file or making changes that don't fit together. Preventing this takes careful partitioning of tasks plus mechanisms for resolving conflicts. Anthropic raised this warning on April 10, 2026, in "Multi-agent coordination patterns," noting that shared resources worsen two existing problems: the need for workers to be independent and the difficulty of detecting completion. The pattern it applies to is agent teams, where long-lived teammates take work from a coordinator.